# Choosing when Claude speaks in a Slack channel: a Claude Tag decision guide

Three Claude Tag settings in the Claude API's beta organization endpoints control whether and how Claude answers in a Slack channel.

## Should Claude be on here?

Use `enabled`. If the workspace stores `false` but one channel needs Claude, store `true` on that channel, which turns Claude on there regardless. Null clears the setting.

## How should Claude take part?

Use `reply_mode`, an object with a `type`:

| You want | Type | Condition |
|---|---|---|
| Claude to read along, join in when it can help, and pause on its own in quiet or busy channels | `automatic` | |
| Replies only to @-mentions | `mention_only` | |
| The `automatic` behavior with no self-initiated pauses | `always_awake` | Must be enabled for the channel |
| A reply in a thread under each new top-level message | `thread` | Must be enabled for the channel, and Claude must already have been used in it |

This choice is made channel by channel. A workspace cannot hold a reply mode for its channels: the field is always null there, a workspace update that sends a value is refused, and one that sends null has no effect. When a channel stores no mode, the one chosen in Slack applies, or `automatic` if none was chosen.

## What happens while a Slack guest is in the channel?

Use `guest_policy`. Pick `{"type": "allow"}` for Claude to keep answering, `{"type": "restrict"}` for it not to answer, or `{"type": "channel_only"}` for it to answer with only the Bundles attached to the channel itself. Null clears the policy.